**We label Claude projects with a cost code. Which compliance events show the label being set up, and which show edits to the list of allowed codes?**

The label is called a tag key, and the Claude Compliance API uses a separate activity type for each of your questions. `claude_project_tag_key_created` records that a tag key for Claude projects, such as a cost code, was created.

Edits to the list of values the key accepts are recorded as `claude_project_tag_key_values_updated`. That type covers values being added to the list, put back on it, or archived from it. Both names work in the `activity_types[]` filter of `GET /v1/compliance/activities`.